**How to send a local PNG to the Claude API with a tool attached (Python)**

These steps follow the Claude Cookbook's vision-with-tools recipe, which extracts nutrition facts from a label image using the `anthropic` Python SDK.

1. Install the libraries, import them, create the client and choose the model.

```python
%pip install anthropic IPython
```

```python
import base64
from anthropic import Anthropic
from IPython.display import Image

client = Anthropic()
MODEL_NAME = "claude-opus-5-5"
```

`Image` is what the recipe uses to display the label file before sending it.

2. Turn the file into base64, a text encoding of binary data. Open it in binary mode, encode the bytes, and decode the outcome into a string.

```python
def get_base64_encoded_image(image_path):
    with open(image_path, "rb") as image_file:
        binary_data = image_file.read()
        return base64.b64encode(binary_data).decode("utf-8")
```

3. Wrap the string in an image content block. The block's `type` is `"image"`, and its `source` holds three keys: `type` set to `"base64"`, `media_type` set to `"image/png"` for a PNG file, and `data` holding the string.

```python
message_list = [{
    "role": "user",
    "content": [
        {"type": "image", "source": {
            "type": "base64",
            "media_type": "image/png",
            "data": get_base64_encoded_image("../images/tool_use/nutrition_label.png"),
        }},
        {"type": "text",
         "text": "Please print the nutrition information from this nutrition label image."},
    ],
}]
```

4. Make the request. Here `nutrition_tool` is a dictionary with `name`, `description` and `input_schema` that defines a custom tool describing the fields to extract. It goes in the `tools` list of the same call that carries the image, and `max_tokens` is 4096.

```python
response = client.messages.create(
    model=MODEL_NAME, max_tokens=4096, messages=message_list, tools=[nutrition_tool]
)
```